**I'm tired of approving every single GitHub write during one task in Claude Desktop. Can I approve once and be done, without switching to Auto?**

For many tools, yes. In third-party (3P) deployments, Claude Desktop v19.28495.1 (2026-12-15) added an "Allow for this task" choice to the approval cards for write tools of the built-in GitHub and Microsoft 365 connectors. It appears in tasks and chats outside Auto.

It doesn't cover everything. Tools that send messages or change events still ask every time. Any other tool can be made to behave that way too: when it is set to `ask` in `toolPolicy`, Claude always asks before using it.